A drone-survey firm uses Claude in two places: a pipeline that writes up site inspections and has an identity provider, and a script that the lead developer runs on her desktop to test prompts. Both read the same aging secret, and she would rather not mint two more secrets to look after.

She doesn't need to. The old secret is a legacy workspace key, a Developer API key that acts as no one, and two of its three replacements aren't new Developer API keys. The pipeline should move to Workload Identity Federation, which needs no long-lived key; the Workload Identity Federation page explains the move under Migrate from API keys. Her desktop script should use CLI sign-in, covered under Sign in with the CLI on the Authentication page. Only code that fits neither case takes the third option, a personal or service account key.